**Key files of the road trip planner quickstart**

Three files in the road trip planner (anthropics/claude-quickstarts, a Next.js chat on a Claude Managed Agent session) are worth reading before changing anything. `src/lib/use-managed-agent-session.ts` is the client runtime: one EventSource, the SDK accumulator and the habit of re-syncing on connect. `agents/setup.sh` is where each credential's `injection_location` is set. `agents/roadtrip-planner.md` contains the planner prompt and the `multiagent` roster, which names `agents/plan-reviewer.md` by path.